Jun tries to launch ultrareview on a large refactor, as he did last month, and Claude Code refuses to start it. Nothing on his laptop has changed, but the week before, his company began preparing to run cloud coding tasks on its own servers.

An organization setting explains the refusal. Claude Code refuses to start ultrareview while **Allow self-hosted environments** is on. An Owner turns that setting on at the **Cloud environments** admin page (claude.ai/admin-settings/cloud-environments) to enable self-hosted environments, the Team and Enterprise public beta that executes Claude Code cloud sessions on infrastructure the organization operates. It is off by default.

The condition is the setting itself, so Jun should raise the matter with an Owner. Organizations whose developers rely on ultrareview should account for this limitation before turning the setting on.